A second positive control in the Binder Gauntlet PD-L1 sample (anthropics/life-sciences) shows the PD-1-binding face of the target held more tightly than by the natural receptor. The partner here is a PD-1 variant engineered for high affinity, captured with human PD-L1 in a 2.9 Å X-ray structure. That complex is deposited in the Protein Data Bank as entry 5IUS.